**One scope for reading and downloading a Zoom Phone voicemail**

Downloading a voicemail, fetching its details, and fetching a user's voicemail details from a call log are three separate Zoom Phone API endpoints, but they do not have separate OAuth scopes. Per `granular-scopes.md` in the partner-built Zoom plugin for Claude, "Download a phone voicemail", "Get voicemail details" and "Get user voicemail details from a call log" all map to one shared granular scope, available unsuffixed or with `:admin` or `:master` appended:

```
phone:read:voicemail
phone:read:voicemail:admin
phone:read:voicemail:master
```